**Q: If my TypeScript Agent SDK run fails, do I lose the IDs I need to rewind files? I figured an error just shows up as another message.**

It does more than that: a single-shot `query()` in the TypeScript Claude Agent SDK throws after yielding an error result. Wrap the loop that collects file checkpoint UUIDs in `try`/`catch`, with the variables declared outside it. When the failure was an error result, the loop has already captured the session ID and checkpoints. Connection or process failures yield no result message, so confirm both exist before rewinding. Here `response` is the object `query()` returned:

```typescript
const checkpoints: string[] = [];
let sessionId: string | undefined;

try {
  for await (const message of response) {
    if (message.type === "user" && "isReplay" in message && message.isReplay && message.uuid) {
      checkpoints.push(message.uuid);
    }
    if ("session_id" in message && !sessionId) {
      sessionId = message.session_id;
    }
  }
} catch (error) {
  console.error(`Session ended with an error: ${error}`);
}
```